**Operations briefing: running a Zoom webhook endpoint**

This briefing covers the timers and operational hooks described in the Zoom plugin's webhook server example, which is part of the rest-api skill in the anthropics/knowledge-work-plugins repository.

**Revalidation.** According to the example, Zoom rechecks each webhook endpoint automatically every 72 hours. If that revalidation fails 6 consecutive times, Zoom disables the webhook. Email notifications arrive earlier, the first at 2 failures and the second at 4.

**Redelivery.** A failed webhook is retried automatically 3 times with exponential backoff. The gaps are 5 minutes from the initial failure to the first retry, 20 minutes from the first retry to the second, and 60 minutes from the second to the third.

**Duplicate tracking.** The retry-handling snippet remembers the IDs of processed events in a set called `processedEvents`. Entries are temporary, because each one is deleted after 2 hours:

```javascript
setTimeout(() => processedEvents.delete(eventId), 2 * 60 * 60 * 1000);
```

**Event coverage.** The production server's async `switch` sends `meeting.started`, `meeting.ended` and `recording.completed` to their own handlers. Any other event name appears in the logs as unhandled until a case is added for it.

**Health and shutdown.** A `GET /health` route reports a status of `ok` together with a timestamp, and a `SIGTERM` signal makes the process exit with code 0:

```javascript
app.get('/health', (req, res) => {
  res.status(200).json({ status: 'ok', timestamp: new Date().toISOString() });
});

process.on('SIGTERM', () => {
  console.log('SIGTERM received, shutting down gracefully');
  process.exit(0);
});
```